Step 09, "Set up the prod environment," in the playbook of Anthropic's forward deployed engineering (FDE) team begins once an agent clears the bar on the golden dataset, its set of real eval cases. The build team deploys the MCP servers, containers and agent runtime to production and repoints each tool at production systems of record with production credentials. It integrates surrounding systems, implements the trigger workflow, deploys the agent UI, and implements the agreed identity, access controls and entitlements. A production smoke test is then recommended to confirm the agent reaches every tool and can complete a case.